Not remembering what a resource is called, or which flags an action takes, is solved inside the terminal when working with `ant`, the Claude API's command-line tool. Commands follow a `resource action` pattern, so discovery goes in two steps: first get the local list of resources, then ask one subcommand for its flags and parameters. Both steps use `--help`.

```bash
ant --help
ant beta:sessions create --help
```